A Jira Cloud search can test a field in several ways. Equality and comparison use `=`, `!=`, `>`, `>=`, `<` and `<=`. Membership uses `IN` and `NOT IN`, a contains match uses `~` with `!~` as its counterpart, and missing or present values use `IS EMPTY` and `IS NOT EMPTY`. The remaining four are `WAS`, `WAS IN`, `WAS NOT IN` and `CHANGED`. Together they form the JQL operator list (JQL is Jira's search query syntax) given by the jira-api skill in Anthropic's `claude-tag-plugins` repository.

```
assignee IS EMPTY AND created >= -1w
```